**About to delete my Claude account. I already ran a data export, so my artifacts are covered, yes?**

Don't count on it. Claude data exports list artifacts as links, a change that is rolling out, and you can't open those links after you delete or close your account. The export that gets emailed to you when a personal account closes won't help either, since it doesn't include artifacts. Before you delete or close the account, save every artifact you want to keep: open each one, then export or download it where that option is available.